Effort has a wider scope than thinking on the Claude API. Thinking is the work Claude does before it answers. Effort sets how many tokens Claude spends on the entire response, and that includes how often it thinks and how deeply. The two take separate values: `high` is an example of an effort level, whereas `adaptive` is a thinking type and is not an effort level.